Gainsight (Customer Communities) is a plugin listed in the Claude marketplace on claude.com, under the tagline "Ask your AI for the community insights you need." Its listing calls the product the Gainsight Community MCP and says that it connects a Gainsight Customer Community to Claude. With that connection in place, a user asks Claude for insights about the community in natural language.